**An approved tool call denied with a validation error (Claude Agent SDK)**

A tool call could end up denied with a validation error on Claude Code versions earlier than v2.1.207, even when the application had allowed it. This happened when the `canUseTool` callback, which answers Claude's tool approval requests in the Claude Agent SDK, returned an allow result with the tool input field left out. Those versions refused such a result. The missing field was `updatedInput`, which Python spells `updated_input`, as in `PermissionResultAllow(updated_input=input_data)`, where `input_data` is the input the callback received.